**One report for deep readers and skimmers**

Some board members read a nonprofit's results closely, while many donors glance through the pages for highlights. Claude designs for both habits at once by keeping the full data available and making every section easy to scan. It does so with deliberate type choices, colors that hold together across the document, professional charts, and a hierarchy that makes the order of importance clear. This balance of detail and scannability characterizes the design of an impact report that Claude creates.